**Applying a Claude Tag environment to channels named `inc-*`**

An Owner wants one environment, the sandbox setup for Claude Tag sessions in Slack, on all channels whose names fit `inc-*` and nowhere else. Selecting it on a single channel affects just that channel. Selecting it on the workspace reaches all channels there that lack their own choice, and the **Slack** page reaches all workspaces. Matching by name is the job of a channel rule, which takes priority over the setting of the workspace or **Slack** page it belongs to.